Claude for Manufacturing, Anthropic's plugin for plant work, mostly runs without connectors: eleven of its twelve atomic skills work with none. Scheduled exports are the designed path rather than a fallback, and a folder of CSV files is enough to run those skills. Connectors make the data fresher but are not mandatory for them. The one exception is `design-space-explore`, which needs a live CAD connection.